The operations manager of a property maintenance firm tracks repair jobs as tickets in RT (Request Tracker). Before his dispatchers change their routine, he wants to know how much of their daily ticket work an assistant connected to that system could cover.

The RT (Request Tracker) plugin in the Claude marketplace connects Claude to a live RT instance through the REST2 API, and it supports five kinds of work:

- searching tickets with TicketSQL, the query syntax the plugin uses for ticket searches
- reading ticket details and history
- creating and updating tickets
- adding comments and replies
- looking up queues and users

He can hold that list against a dispatcher's morning. Finding the open plumbing jobs is a search, checking what happened on one job is reading its history, and logging a new leak means creating a ticket.